A procurement lead at a hospital network buys most of its software from outside suppliers. Her security team is tightening its own practices because AI is shortening the time between a flaw's discovery and its exploitation, and she wonders whether her supplier questionnaire should change too.

Anthropic's article "Preparing your security program for AI-accelerated offense" says it should: apply the same expectations to vendors that you apply to yourself. The article expects the processes for handling vulnerabilities, both in your own code and in software bought from vendors, to come under far more pressure over approximately the next two years. It recommends that third-party risk management ask suppliers two things. The first is how they are themselves preparing for accelerated exploit timelines. The second is whether they are scanning their own code. She adds both questions to the questionnaire.